Over a few months, Priya's recruiting team has built five routines in Claude Cowork: one screens résumés, one drafts outreach notes, and the others handle interview prep. Colleagues keep asking her to forward them one at a time, and she wants a tidier way to get them to everyone.

These routines are skills, which often begin as one person's way of working. To scale Claude Cowork skills across a whole team efficiently, Priya bundles them into a plugin. She should choose carefully which ones go in. Good candidates have been run through evals (checks against the cases the team cares about) and hold up on more than one person's use cases. A skill that has only ever been tried on Priya's own work hasn't cleared that bar yet. Picking the two or three skills her teammates rely on most is a sensible way to start.